**Zoom RTMS SDK platform support**

The Zoom RTMS SDK, according to the RTMS troubleshooting guide in the Zoom plugin of Anthropic's knowledge-work-plugins repository, currently supports two platforms: darwin-arm64 (Apple Silicon) and linux-x64. Three are listed as not yet supported: Windows, darwin-x64 (Intel Mac) and linux-arm64. On an unsupported platform the symptom is a failed SDK installation, and the workaround the guide names is a manual WebSocket implementation in place of the SDK.